**Two engineers plan a multiagent build on Claude Managed Agents**

Priya had drafted a design in which one agent delegates to several subagents, each working in its own session thread. Tomás asked what they would have to switch on to get threads.

"Nothing beyond the beta header," she said. "Threads are always on in the Managed Agents API. We send `managed-agents-2026-04-01`, and the feature is in beta for every model."

He wondered whether their choice of platform mattered. She listed four that offer it in beta: the Claude API, Amazon Bedrock, Claude Platform on AWS, and Claude Models on Google Cloud (Anthropic managed).

Tomás then asked what happens to a session's transcript once the work ends. "It stays," Priya answered. "Sessions are stateful resources, so transcripts persist until we delete them."

For the design document, she recorded the data-handling status too. Managed Agents isn't eligible for zero data retention (ZDR), except for self-hosted Managed Agents under Legacy ZDR. It isn't eligible for HIPAA, and that applies to every Managed Agents sub-feature, threads among them. The terms cover `/v1/agents`, `/v1/sessions` and `/v1/environments`.

His last question concerned the `auto` permission policy. Could the delegating agent simply tell a subagent that a tool call was approved?

"That message wouldn't count as our intent," she said. "Under `auto`, our own `user.message` events can lead the server to allow a call it would have denied. We don't post into a subagent's thread, and the primary thread agent's messages to the subagent aren't counted, so nothing in that thread speaks for us."